Two different limits can end a Claude API stream in the Anthropic Ruby SDK. One measures time with no incoming data after the stream has started, and by default it trips at 5 minutes. The other measures how long the stream runs, and it applies when `timeout` has been set on the client or in `request_options`. The first limit is changed with `stream_idle_timeout`, which accepts seconds or `nil` (no limit) in those same two places.

```ruby
anthropic = Anthropic::Client.new
stream = anthropic.messages.stream(
  max_tokens: 1024,
  messages: [{role: "user", content: "Write a short poem."}],
  model: Anthropic::Model::CLAUDE_OPUS_5_6,
  request_options: {stream_idle_timeout: 120}
)

stream.text.each { |text| print(text) }
```